# Test plan: output checks for tool-using Claude apps with thinking off

Turning off thinking is stable on the Claude API, Amazon Bedrock (bedrock-runtime included), Claude Platform on AWS, Claude Models on Google Cloud (Anthropic managed and Google managed) and Microsoft Foundry. It is eligible for zero data retention (ZDR), though Covered Models carry restrictions. A request can be accepted and still produce output that breaks an app, so these tests inspect the response content.

**Test 1: tool calls stay out of the text (Claude Opus 5, `"disabled"`).** Scan the text for tool-call markup, `<thinking>` and other internal tags. A call written as text is never executed and lingers in the history for the following turns. On failure, replace the off setting with adaptive thinking at a lower effort level.

**Test 2: required calls happen with JSON output (Claude Haiku 5.5, `"disabled"`).** Ask a question that needs one of your own tools and request JSON output. Claude Haiku 5.5 can skip the needed call while thinking is off. Requests that pair JSON output with your tools should send `{"type": "adaptive"}` or omit `thinking`.

**Test 3: progress updates survive the round trip (Claude Sonnet 5.5, `"between_tools"`).** Do not assert that `thinking` blocks are absent. The model skips thinking before its response, but its short notes between tool calls, known as progress updates, arrive as `thinking` blocks with summary text. Assert that your code returns them unmodified with the rest of the turn.

**Test 4: empty blocks are handled (Claude Sonnet 5.6).** This model always thinks, and by default it conceals progress updates longer than a sentence or two, returning empty `thinking` blocks for them. If the app displays updates, confirm that the thinking display value is set to show them.